Relaying a user's wishes down the chain does not turn them into intent at the lower level. When a coordinator in a Claude Managed Agents (beta) multiagent session writes to a worker that the user wants a config file rewritten, that sentence sits in a subagent thread, where the client never posts. The `auto` tool permission therefore does not treat it as the client's intent, which comes only from what the client sends on the primary thread. The server may nonetheless read the sentence, and it can tip the allow-or-deny decision either way.